**Quick check: raw PCM from the Zoom Video SDK should be played at 32000 Hz, not 44100, yes?**

Yes. The Zoom plugin's raw audio capture guide for the Zoom Video SDK on Windows, in Anthropic's knowledge-work-plugins repository, lists a wrong sample rate in FFmpeg as a common issue. It gives the cause as assuming 44100 Hz instead of 32000 Hz, and the fix is to pass the correct rate through the `-ar` flag:

```cmd
ffplay -f s16le -ar 32000 -ac 1 audio.pcm
```

To confirm the rate in code, call `AudioRawData::GetSampleRate()`, which the guide says usually returns 32000.